An installation preference (Installed by default, Available to install, Required or Not available) for an organization plugin on Claude Team or Enterprise plans covers the whole plugin rather than a single version. If an admin moves a plugin from "Not available" to another setting, or gives more groups access, the members who gain access can open its earlier versions as well. That includes versions added while the plugin was hidden.